Setup instructions written for one product won't match the other word for word when you configure IP allowlisting (beta). Enabling and saving look alike: the toggle reads **IP allowlist**, and **Save** is followed by a confirmation. Entering addresses starts with **Add IP range** in claude.ai but **Add entry** in the Claude Console. The lockout checkbox is **Allow owners to access this settings page from any IP address** in claude.ai, while the Claude Console names it **Allow admins to access this settings page from any IP address**.